A data analyst wants to change the sample numbers in a carrier demo and needs to know which file drives which screen. In the telecom example (ACME Mobile) of Anthropic's anthropics/commerce-agents repository, the fixtures in `data/` split by surface.

The storefront is fed by `catalog.json`, `users.json`, `orders.json`, `policies.json` and `memory-seed.json`. The merchant portal is fed by `merchant_metrics.json` (daily base motion), `merchant_subscribers.json` (weekly series per plan, rate card, cohorts), `merchant_inventory.json` (device stock), `merchant_campaigns.json` and `merchant_messages.json`. To alter a plan's weekly series, he edits `merchant_subscribers.json`; for device stock, `merchant_inventory.json`.

Sessions and identity are handled elsewhere, in the shared host code in `demo_common/`. There a session id stands for a demo profile or for the one merchant.